`parallel-subagent` is a component of the Parallel plugin for Claude, listed in the marketplace after the plugin's skills. Its role is narrow: it runs parallel-cli commands and returns the output. It has one stated limit, which is that it cannot read files. The plugin itself provides web search, research and scraping for public pages.